A release engineer relies on an automatic check that calls a server tool before certain actions go ahead. After the administrator tightened tool approvals, the check went quiet, yet the actions kept happening.

The check is a hook, and it is being stopped by `toolPolicy`, the tool-approval map in a `managedMcpServers` entry of Claude Desktop on 3P (third-party). Setting a tool to `blocked` can stop a hook. In SSH sessions the rule is tighter: anything except `allow` set by the tool's exact name can stop it, so a wildcard such as `read_*` may not be enough. When a hook is stopped, the action it guards can still run.

Hooks may need "Always allow", so the administrator should set the tool to `allow`, using its exact name for SSH sessions. For plugin servers that Claude Code runs, no policy value stops hooks there or to SSH hosts.